During a pipeline call, a sales lead wants to see only the biggest deals without rearranging the shared spreadsheet that four teammates have open in Claude.

Claude Sheets, the spreadsheet built into Claude (beta on Pro, Max, Ultra, Team, and Enterprise plans), lets him sort or filter either for himself or for all users of the sheet. Choosing himself suits this call.

To filter, he right-clicks a cell in a table and selects "Filter." There he can also type which rows to show in plain words, such as "top 10 by revenue" or "overdue." When Claude does the work, it counts toward usage limits.

To sort, he right-clicks a cell and opens the sort menu. Selecting "Custom sort" sorts by several columns, for instance by region and then by close date.